**One span for request details and token usage**

Request details such as `url.path` and `http.response.status_code`, along with token counts such as `gen_ai.usage.cache_read.input_tokens`, can be read from a single OpenTelemetry span for a Claude Messages request. That span is `anthropic.messages.create`, which combines the request span attributes with the token usage attributes. The Claude API and the Anthropic SDK each emit a version, and the SDK's adds the attributes that all SDK spans for requests have.